During nightly restocking, a hardware retailer's sales table gets locked and queries fail. The developer's handler swallows the exception and sends nothing, leaving the script that Claude wrote to hang.

Programmatic tool calling, where Claude's code invokes your tools from a code execution container (`code_execution_20260120` or later), has a simple route for failures. Put the error message in the `content` of the `tool_result` that answers the call:

```json
{
  "type": "tool_result",
  "tool_use_id": "toolu_abc123",
  "content": "Error: Query timeout - table lock exceeded 30 seconds"
}
```

The running code receives that text as the result of its call, and with a supported model such as `claude-opus-5-6` it can handle the failure appropriately. Silence is worse, since a call left unanswered for about 4 minutes raises a `TimeoutError`. The explanation belongs inside `content`, because the `user` message replying to programmatic calls can't include separate text blocks.